**What is the anthropics/claude-ai-mcp repo on GitHub actually for?**

It is the communication hub for MCP integration in Claude.ai, where MCP stands for Model Context Protocol. The repository carries the title "Claude.ai MCP Integration", and it serves two purposes. The first is keeping people informed about technical changes to how Claude.ai works with MCP. The second is giving them a place to report bugs or ask for features. Announcements about technical changes appear in the repository's Discussions, while bug reports and feature requests are filed through its Issues.